**Error: "`tool_use` ids were found without `tool_result` blocks immediately after". Claude had called my tools plus a server tool. Causes?**

Two mistakes produce that 400 `invalid_request_error` in the follow-up to a mixed `tool_use` response, meaning one with client tool calls and a waiting server tool.

The first is placing text or other content before the `tool_result` blocks, such as a line saying "Results below". The second is leaving out a `tool_result` block, for instance answering one of two client calls.

To fix both, make the user message hold only `tool_result` blocks, with one for each client `tool_use` block and each `tool_use_id` set to that call's `id`. The waiting server call gets no `tool_result` from you, because the Claude API runs it.